**How much of a response goes back into the conversation?**

All of it. When an async tool loop on the Claude Messages API saves a response for the next request, picking out just the text and the tool calls is the wrong approach, since the response may also hold thinking blocks. Follow the sample Python async tool loop, which puts each response that it stores into `messages` whole. The field to keep intact is the response's `content`.